A jewelry maker has a photo of her silver bracelet and a photo of a model, and she wants a short vertical clip of the model wearing the piece. With the QuickDesign CLI (`@quickdesign/cli`), that is Seedance 2.0 reference-to-video. She repeats `--reference-image` for each picture and points to them in the prompt as `@Image1` and `@Image2`:

```bash
quickdesign video generate --provider seedance \
  --reference-image https://cdn.example.com/bracelet.jpg \
  --reference-image https://cdn.example.com/model.jpg \
  --prompt "@Image2 wearing @Image1, slow catwalk" \
  --aspect-ratio 9:16 --duration 5 --wait -o ./catwalk.mp4
```

The bracelet comes first and the model second, so the prompt puts the model in the bracelet. For a studio still, she uses the image command, again with `--wait` and `-o` to save the file:

```bash
quickdesign image generate \
  --prompt "studio photo of a silver bracelet on white background" \
  --model nano-banana-2 --wait -o ./bracelet.jpg
```